**My Java class has a public field that Claude shouldn't fill in, and a private one that it should. Do I have to change visibility to fix the structured outputs schema?**

Leave the modifiers alone and use two Jackson annotations. The Claude Java SDK builds the schema for Claude's JSON response from `public` fields and getters by default, skipping the rest. `@JsonIgnore` removes a `public` field or getter from the schema. `@JsonProperty` does the reverse, adding a field or getter that isn't `public`.

```java
static class Book {
    public String title;

    @JsonIgnore
    public String genre;

    @JsonProperty
    private String subtitle;
}
```

The schema for `Book` contains `title` and `subtitle` but not `genre`. Keep at least one property per class: ignoring every `public` member with nothing else included causes a validation error.